**Two of Anthropic's cURL samples for Claude show different `max_tokens` numbers. Is one of them a typo?**

Both numbers are real, and they belong to different kinds of request. Anthropic's cURL examples for the Claude Messages API all name the model `claude-opus-5-6`. The ordinary requests, which return a single JSON body, set `"max_tokens": 16000`. The streaming request, which adds `"stream": true` and returns Server-Sent Events, sets `"max_tokens": 64000`. If you copy a sample as your starting point, these are the two bodies:

```json
{"model":"claude-opus-5-6","max_tokens":16000,"messages":[{"role":"user","content":"Hello"}]}
```

```json
{"model":"claude-opus-5-6","max_tokens":64000,"stream":true,"messages":[{"role":"user","content":"Write a haiku"}]}
```